**Human approval for risky agent actions: the origin of HumanLayer**

An autonomous AI agent is useful because it can act, and some of its actions can do damage. HumanLayer, a startup profiled by Anthropic in November 2025, grew out of this tension.

Dexter Horthy was building autonomous agents to manage SQL warehouses when he ran into an obstacle to adoption. Companies were uneasy about letting AI applications perform sensitive operations, such as dropping database tables, without supervision. From this came HumanLayer's core insight: the most useful functions in a piece of software are often the riskiest ones too, especially in systems powered by large language models (LLMs), which are non-deterministic.

The first version of the product, built in August 2024, shows the idea at small scale. "Our MVP was an agent that would coordinate with humans in Slack and could do basic cleanup, like dropping any table that hadn't been queried in 90+ days," Horthy explained. "We weren't comfortable with an AI application running raw SQL unsupervised, so we wired in some basic human approval steps." He demoed this minimum viable product to different startups around San Francisco and signed his first paying customers.

Once the company had landed in Y Combinator's F24 batch, the team went all in on offering that kind of human contact as an API and SDK. With it, an AI agent can ask a person for feedback, input or an approval, and the request can travel by Slack, email, SMS or another channel.